**Which fields should we keep for escalations?**

*I'm writing our on-call runbook. When server-side fallback on the Claude API misbehaves and we escalate to support, what has to be in the logs already?*

Keep two items: the request ID and the response's `stop_details`. Those are what to send support for a problem with server-side fallback, the beta feature that retries a refused request on another model.

The runbook can also list checks to try before escalating. `usage.iterations` shows each model that ran, in order, and the `fallback` blocks give the category of each refusal. For a response that's still a refusal, read `stop_details` together with `usage.iterations` to find the cause. If `recommended_model` names a model, for instance, that model was rate limited or overloaded.